Tomás, a developer at a mobile carrier, sketches the quickest way to let his plan-change assistant remember customers: give it a button of sorts that it presses whenever it hears something worth keeping. A colleague asks whether that will slow the chat.

Anthropic's guide to the anatomy of effective commerce agents (September 2, 2026) argues that a tool the agent calls to save a fact is the wrong design for a latency-sensitive commerce agent. Every save is a tool call inside a user-facing turn. Unless the whole store is in context, a save also needs a read first to update or dedupe, and that read is a round of its own.

The tool puts one more decision in front of the agent on every turn, too. In Anthropic's evals, that competition for attention showed up as missed memories. The guide recommends a separate agent that writes memory asynchronously.